The `--` separator in `claude mcp add` goes before the server command of a stdio MCP (Model Context Protocol) server, one that Claude Code runs as a local process. If the command works in your terminal but `claude mcp get <name>` shows something different from what you typed, the separator was probably left out. Remove the server and add it again with `--` in place. Before Claude Code v2.1.285, `claude mcp get` printed no `Command` line for a stdio entry saved without a `type` field, such as a hand-written `.mcp.json` entry. `claude mcp list` prints the command line either way.